**Changing your mind about a status, and what happens to the note**

Three months ago, a developer of a museum audio-guide app marked a security control as Accepted risk in claude.ai and wrote a paragraph explaining why. The situation has worsened, and she now wants it to read Failed. She wonders whether the paragraph will survive.

She makes the change by attesting to the control again on the Security posture page. An attestation records how the organization stands on a control, and Anthropic stores the latest one. Unless the save is refused, attesting again replaces the fields: the value, the time, any end date and the attesting account. The comment, which is her saved written answer, has three possible outcomes: kept, replaced, or deleted. Since deletion is one of them, she should copy the paragraph beforehand if she wants its exact wording.